# Decision Guide: What Is Filling the Context Window?

Three Claude API features address different problems in applications that use tools heavily. Match the symptom to the feature.

**Intermediate tool results are large, or the chain of calls is long.** Choose programmatic tool calling. This server-side feature has Claude write a script that makes the tool calls from the code execution container, so bulky results can be filtered in code before anything reaches Claude's context window.

**The tool library is large, yet any one request needs only a few tools.** Choose the tool search tool, also server-side. Claude discovers tools dynamically, and the full set of definitions never has to be loaded into context. The schemas it finds are appended to the request instead of being swapped in, so the prompt cache is preserved.

**The application decides that the tool set has changed partway through a conversation.** Choose mid-conversation tool changes, a beta feature for adding and removing tools between turns. Rewriting the `tools` parameter is the costly route: it alters the very front of the prompt prefix and invalidates the whole cache, which is why `tools` is normally fixed for the life of a conversation. The beta feature keeps the cached prefix alive. It requires a beta header and a supported model, and Claude Sonnet 5 is not supported.

| Problem | Feature |
|---|---|
| Many chained calls, large results | Programmatic tool calling |
| Many definitions, few relevant | Tool search tool |
| Application changes the tool set | Mid-conversation tool changes (beta) |